**`docs:delete` and `docs:delete:admin`**

`docs:delete` and `docs:delete:admin` are the two classic Zoom OAuth scopes for removing a Zoom Docs file. Both are described as "Delete a file", and each has exactly one associated API, also named "Delete a file". In the Zoom plugin's classic scopes reference (`anthropics/knowledge-work-plugins`), that API does not appear under `docs:write:admin`, whose entries are "Create a new file" and "Modify metadata of a file".